**"List my open tickets", answered through an MCP server**

A user's question about open tickets can be sent to `claude-opus-5-6` together with access to a ticket tool hosted on an MCP server. In Go, four things go into one struct: the beta flag, the server's address and name, a toolset that permits only `search_tickets`, and the user message. The feature is the Claude API's beta MCP connector, and the struct is `anthropic.BetaMessageNewParams`.

```go
params := anthropic.BetaMessageNewParams{
    Model:     "claude-opus-5-6",
    MaxTokens: 16000,
    Betas:     []anthropic.AnthropicBeta{anthropic.AnthropicBetaMCPClient2025_11_20},
    MCPServers: []anthropic.BetaRequestMCPServerURLDefinitionParam{
        {URL: "https://mcp.example.com/mcp", Name: "my-server"},
    },
    Tools: []anthropic.BetaToolUnionParam{
        {OfMCPToolset: &anthropic.BetaMCPToolsetParam{
            MCPServerName: "my-server",
            DefaultConfig: anthropic.BetaMCPToolDefaultConfigParam{Enabled: anthropic.Bool(false)},
            Configs: map[string]anthropic.BetaMCPToolConfigParam{
                "search_tickets": {Enabled: anthropic.Bool(true)},
            },
        }},
    },
    Messages: []anthropic.BetaMessageParam{
        anthropic.NewBetaUserMessage(anthropic.NewBetaTextBlock("List my open tickets")),
    },
}
response, err := client.Beta.Messages.New(ctx, params)
```